The MCP Progressive Disclosure Working Group publishes its meetings at meet.modelcontextprotocol.io under the tag `progressive-disclosure-wg`, reachable at https://meet.modelcontextprotocol.io/tag/progressive-disclosure-wg. Anyone can attend. For chat, this Model Context Protocol group uses the #progressive-disclosure-wg channel, which is hosted on the MCP Contributors Discord. Membership of the working group is not a condition for joining a meeting.